**Two separate controls for network access in the TypeScript Agent SDK**

Network access by the WebFetch tool and network access by sandboxed Bash commands are governed differently in the TypeScript Agent SDK. WebFetch follows permission rules, and sandbox network settings leave it unrestricted. Sandboxed Bash commands follow those sandbox network settings, on the condition that the surrounding `SandboxSettings` object, passed to `query()` as `sandbox`, has `enabled: true`. The settings for the Bash side are placed under `sandbox.network`, whose type is `SandboxNetworkConfig`.